A solo immigration lawyer who works with two assistants is drafting next year's software budget and needs a starting figure for giving Claude access to legal records. For Lawstronaut, a plugin in the Claude marketplace that connects Claude to the Lawstronaut Model Context Protocol (MCP) server, the listing says plans start at $15 per user per month. The price is counted per person, so three users at the starting rate would come to $45 a month. That $15 figure is where plans start, according to the listing, so it is the minimum she should enter in the budget. The listing presents the plans as a way to research, draft, automate compliance and build legal AI workflows with legal data that stays up to date as the law changes.